Local session endpoints and remote session endpoints are the two families into which the Compliance API, for Claude Enterprise organizations, sorts conversations with Claude apps and agents. The local family, at `/v1/compliance/apps/sessions/local`, returns sessions that run on users' machines. The remote family, at `/v1/compliance/apps/sessions/remote`, returns sessions running in the cloud in Anthropic-managed environments. It additionally returns Claude Tag sessions that run on a self-hosted runner pool, plus sessions in the new projects experience no matter where they run. Coverage of those last two products is in beta.